**Clone URL with a token in it**

*Can I give marketplace validation my usual clone URL, access token embedded and `.git` on the end?*

Keep the `.git` if you like, but remove the token. In the Claude Enterprise Plugins API, `validate_repository` returns `400` when `repository_url` carries credentials. It reads public repositories anonymously.

The URL must look like `https://github.com/{owner}/{repo}` and be at most 2,048 characters. A `400` also results from another host, a longer path such as `/tree/main`, a port other than 443 or 80, a missing URL, an extra field, or a body that isn't a JSON object. Put the branch in `ref`, as in this Python SDK call:

```python
import anthropic

client = anthropic.Anthropic()
report = client.organization.plugin_marketplaces.validate_repository(
    repository_url="https://github.com/example-org/claude-plugins.git",
    ref="main",
)
```